Tunde's gateway at a payments startup accepts OpenTelemetry data under `/otlp`, and the address his team normally uses for traces ends in `/v1/traces`. He is unsure how much of that path belongs in the Terraform setting for the export address.

For the `anthropic_telemetry_destination` resource in the Anthropic Terraform provider, `endpoint_url` may carry a path prefix such as `/otlp`. It should not include the per-signal path `/v1/traces`, because the API appends that path itself on delivery. Tunde keeps the prefix and drops the rest:

```terraform
resource "anthropic_telemetry_destination" "gateway" {
  endpoint_url = "https://gateway.example.com/otlp"
  workspaces   = { all = {} }
}
```

The hostname here is a placeholder. Some collectors take traces on a different path. In that case, `traces.endpoint_url`, a setting inside the optional `traces` argument, should be set as well.